**Keeping a header's value from both Anthropic and the destination**

To have a header's value absent from what Anthropic is told about a Claude Tag session's request, and absent from the forwarded request as well, set the self-hosted Agent Proxy to remove that header. Anthropic still learns the header's name through the check, which describes each HTTP or HTTPS request before forwarding. Consider the host before choosing removal, since the header is stripped from the request the host receives too. This option belongs to the public beta proxy that you run for a self-hosted environment.